# How to Find and Read the TopCounsel Plugin Listing

This guide is for someone who needs outside counsel, meaning lawyers from outside their own organization, and who wants to look at TopCounsel by The L Suite, a plugin in the Claude marketplace.

**Step 1: Open the listing.** It is at claude.com/marketplace/plugins/topcounsel, under the tagline "Outside Counsel recommendations from Inhouse Counsel."

**Step 2: Compare your need with the plugin's purpose.** TopCounsel is meant for finding the right outside counsel for a specific matter, and it bases its recommendations on insights and rankings from The L Suite.

**Step 3: Note who is behind it.** The maker of the plugin is The L Suite. In its own description, it is the leading community of in-house counsel, the lawyers employed within organizations, and it puts their number at 5000+.

**Step 4: Check the tools.** Under the heading "Tools," the listing has a single entry:

```
find_outside_counsel
```

**Step 5: Read further if you need more detail.** The listing points to two websites for more information, topcounsel.ai and lsuite.co.

**Step 6: Add the plugin.** The listing has an "Add to Claude" link, which opens in a new tab.